**Contextual Embeddings**

Contextual Embeddings is a Contextual Retrieval technique presented in the Claude Cookbook guide "Enhancing RAG with contextual retrieval," published September 13, 2024. In Retrieval Augmented Generation (RAG), documents are split into chunks, and each chunk is embedded, meaning converted into a vector representation. Contextual Embeddings inserts a step ahead of that conversion: relevant context is added to every chunk first. Each embedded chunk is then of higher quality, which allows more accurate retrieval and better overall performance.